Suppose a chat interface streams replies from Claude Fable 5.2 and users complain about speed. If the complaint is the silence before the first word, that is time to first token (TTFT), and setting `speed: "fast"` does not target it. If the complaint is that text arrives slowly once it has begun, that is output tokens per second (OTPS). Raising OTPS is the job of fast mode on Claude Platform, which is compatible with streaming messages and shows its gain most visibly there.